**One shared setting across several models**

A property-inspection startup routes report-writing jobs to different Claude models through one wrapper around the Claude API. To trim spend, an engineer plans to attach the same small token allowance to every job so that the model paces itself, whichever model receives the request.

The feature for this is task budgets, and three conditions affect the plan. First, it is a beta feature that is not available on every current model, so the engineer should check availability for each model in the routing table and attach the budget only where it is supported. Second, task budgets carry a streaming requirement, which the wrapper must satisfy before the budget is wired in. Third, a budget below the documented floor is rejected, so the small shared value has to be compared with that floor. Very tight budgets that are accepted can still produce refusal-like behavior.